**Q: I just ran the command that adds the Linear MCP server to Claude Code. It should be live in my session right away, shouldn't it?**

Not according to the Claude Code ROI guide in `anthropics/claude-code-monitoring-guide`, which lists two more steps after `claude mcp add linear -s user -- npx -y mcp-remote https://mcp.linear.app/sse`. The first is to verify that the server is working:

```bash
claude mcp list
```

The second is to restart Claude Code, which the guide says is what activates the integration. With both done, you can move on to the guide's reporting prompts, which ask Claude to use the Linear MCP to analyze your team's velocity alongside Claude Code metrics.